The SDK Size Optimization guide is a use-case document in the Zoom plugin for Claude, found under `partner-built/zoom-plugin` in Anthropic's `knowledge-work-plugins` GitHub repository. It covers ways to reduce the binary size of a mobile app that integrates the Zoom Meeting SDK or the Zoom Video SDK on iOS and Android. Its techniques are ones Zoom recommends, drawn from Zoom's official developer forum and blog. The guide lists two skills as needed, `zoom-meeting-sdk` and `zoom-video-sdk`, each for iOS and Android.